Zingage is an AI-powered platform used in home care, and it serves 400+ home care agencies. Victor Hunt is its co-founder and CEO. According to Anthropic's page for its webinar "From 0 to 1: How Zingage Built AI-Powered Home Care on Claude," Hunt built the company from a personal mission into the platform that those agencies now use.